Claude Opus 4.8 disregards per-message effort without raising an error, which matters when server-side fallback (a Claude API beta) retries a refused request. Per-message effort also narrows which models you may name, because it is a `system` message and is treated like mid-conversation changes. For either feature, all named models need to support such messages, and Claude Sonnet 5 doesn't. Check each model against this rule before adding it to the `fallbacks` list.